An unexpected rewrite of a cached prefix during a long pause can trace back to a missed refresh. In Anthropic's Claude Fable 5.2 tests this happened three times in 886 attempts: a client with a 30-second wait and no retry gave up, the 5-minute prompt cache expired, and the next `max_tokens: 0` call paid to store the prefix anew. With 45-minute pauses, mean session cost was $0.73 including the two sessions hit and $0.65 without them; the higher figure exceeds the 1-hour setting by $0.20. The cause was timed-out keep-alive requests.